Jonas estimates tooling costs for a small studio. One developer loads huge codebases into Claude Code and wants quicker responses, and Jonas has started a spreadsheet with extra price tiers for very long conversations, just in case.

The setting the developer wants is fast mode, toggled with `/fast`, which speeds up supported models such as Fable 5.2 and Opus 5.5. Jonas does need to budget more for it, because fast mode charges a higher price per token than standard speed. Anthropic lists its fast mode rate for each model.

He can delete the extra tiers, though. Fast mode pricing is flat across the full 1M token context window, meaning the per-token rate doesn't step up as the conversation fills more of that window. His sheet needs the fast mode rates for the model in use, with no bands for context length.